**Writing a small Python wrapper for Claude workspace membership. Which ID is positional in each method?**

It depends on the method. Under `client.organization.workspaces.members` in the Anthropic Python SDK, `add` leads with the `wrkspc_` ID and takes `user_id=` as a keyword. `update` and `remove` reverse that: the `user_` ID comes first and `workspace_id=` is the keyword.

```python
import anthropic

client = anthropic.Anthropic()
members = client.organization.workspaces.members
ws = "wrkspc_01JwQvzr7rXLA5AGx3HKfFUJ"
user = "user_01WxYzAbCdEfGhJkMnPqRsTu"

members.add(ws, user_id=user, workspace_role="workspace_developer")
members.update(user, workspace_id=ws, workspace_role="workspace_admin")
members.remove(user, workspace_id=ws)
```

These are Admin API calls, so a key scoped to one workspace won't work. If you authenticate with an `org:admin` access token in `ANTHROPIC_AUTH_TOKEN`, unset `ANTHROPIC_API_KEY` first, since the SDK sends the API key when both are present.